**What effort and thinking configuration sat behind Anthropic's Claude Haiku 5.5 results on Claude Managed Agents?**

Effort for Claude Haiku 5.5 was set to `medium`. Beyond that, Anthropic sent no thinking setting and no output limit, either for Claude Haiku 5.5 or for Claude Haiku 4.5, the model it was compared with. Thinking therefore followed the settings that Claude Managed Agents applies to each model.

Those settings produced different behavior on the 79 scripted tasks: Claude Haiku 5.5 used thinking in 59% of requests, and Claude Haiku 4.5 in 22%. When you cite the cost or pass-rate gap, describe it as a comparison of each model as served. It isn't a comparison at equal settings.